**The Server Card section of Connection Info in the MCP Inspector**

The **Server Card** section appears in the MCP Inspector web client's **Connection Info** panel, where every section can be collapsed, when the connection uses Streamable HTTP or SSE. A Server Card is a static JSON document that describes a remote MCP server, and the web client has supported cards since Inspector 2.21.0. Two buttons sit at the top of the section: **Run hosting checks** and **Refresh**. The Inspector loads the card from the source it saved when the server was imported. Failing that, it uses the reserved location `<server URL>/server-card`.